Months ago, the team behind a ski resort's lift-status assistant set `disable_parallel_tool_use: true` because its handler processed a single request at a time. The team now wants Claude to check all thirty lifts in one script and report only the closed ones.

That goal suits programmatic tool calling on the Claude API. Claude's code runs in a code execution container, calls the lift tool, and filters results before they reach the model's context. The feature needs code execution tool version `code_execution_20260120` or later.

The old setting has to go first, because `disable_parallel_tool_use: true` is not supported with programmatic calling. The handler also needs an update. When a response pauses with `stop_reason: "tool_use"` and `tool_use` blocks whose `caller` names a code execution version, the application replies with one user message containing a `tool_result` for every pending programmatic call.